Nadia administers Claude for a marketing agency and configured her organization's Claude Code policy in the claude.ai admin console. A colleague runs a Cowork session on his own computer in the Claude Desktop app, and her console policy isn't showing up there.

This is expected. Settings delivered from the console are called server-managed settings, and in a Cowork session that runs on the user's machine in the Claude Desktop app, Claude Code doesn't fetch them from the claude.ai admin console. It does read policy deployed to the device, with one exception: when the organization's Claude Desktop configuration sets `requireCoworkFullVmSandbox`.

For these local Cowork sessions, Nadia should look at the policy deployed to her colleagues' devices, and check whether the agency's Claude Desktop configuration sets `requireCoworkFullVmSandbox`.